To let Claude look up open tickets, a support team lead pasted the help desk's API key into a script that sits with his triage instructions. He also downloaded a ready-made bundle of instructions from a forum and is about to switch it on.

Both are custom Claude skills, folders with a skill.md file and optional scripts, and both steps are risky. Sensitive information such as API keys and passwords should not be hardcoded in a skill, so he removes the key. For access to external services like the help desk, he uses an appropriate MCP (Model Context Protocol) connection. He reviews the downloaded skill before enabling it, and he exercises caution with any scripts he adds to his own.

Skills are available on Free, Pro, Max, Ultra, Team and Enterprise plans and require code execution to be enabled.